The Messages API handles streaming refusals with the status Available, for all models, on every one of seven platforms. A streaming refusal happens when a safety classifier stops a Claude response while it streams and the stream closes with `stop_reason` `"refusal"`. The seven platforms are the Claude API, Claude Platform on AWS, Amazon Bedrock, Amazon Bedrock (bedrock-runtime), Claude Models on Google Cloud (Anthropic managed), Claude Models on Google Cloud (Google managed) and Microsoft Foundry. The status is Available on each of them, with no beta label for this API.